`OutputConfig` is where `Effort` is set in the Anthropic Go SDK for the Claude API, and `Effort` controls how deeply Claude thinks on Claude Opus 5.6, Claude Sonnet 5.6 and Claude Opus 5.5. Thinking, Claude's internal reasoning before a reply, is always on for these models. The `OfDisabled` variant of `anthropic.ThinkingConfigParamUnion` returns a 400 on them at every effort, so lowering `Effort` takes the place of disabling thinking. Its default on all three is `medium`.